Adding a computer use or browser use toolset to a streaming Claude Messages API integration calls for a look at the headers it already sends. If `fine-grained-tool-streaming-2025-05-14` is among them, the API answers with an `invalid_request_error`, so that beta header has to be removed from the request. Streaming itself still works with `browser_toolset_20260801` and `computer_toolset_20260801`: the parameters of each member call are delivered whole, in a single `input_json_delta`.